**I searched `AnthropicBedrock` for something named "bearer" and gave up. How is an Amazon Bedrock bearer token passed in?** *Our backend is Python and our tooling is TypeScript.*

It goes in the API key option. The Anthropic Python SDK spells it `api_key`:

```python
from anthropic import AnthropicBedrock

client = AnthropicBedrock(
    api_key="your-bearer-token",
    aws_region="us-west-2",
)
```

TypeScript spells it `apiKey`, with the client imported from `@anthropic-ai/bedrock-sdk`:

```typescript
import AnthropicBedrock from "@anthropic-ai/bedrock-sdk";

const client = new AnthropicBedrock({
  apiKey: "your-bearer-token",
  awsRegion: "us-west-2"
});
```

The token stands in for AWS credentials. If you call Claude models numbered 4.6 or lower, such as `us.anthropic.claude-opus-4-6-v1`, avoid the latest SDK's default API version `2026-10-21`, which can cause a 400 error. Install `"anthropic[bedrock]<2"` with pip and `@anthropic-ai/bedrock-sdk@0` with npm.